What to make, how to judge it and how many iterations to allow are the three things a client tells Claude Managed Agents (beta) when it wants a graded deliverable. The first goes in a plain string, `description`. The second is a string wrapped in a text object and passed as `rubric`. The third, `max_iterations`, may be omitted (3 applies then, and 20 is the ceiling). Together they form a `user.define_outcome` event, written here as a TypeScript object:

```typescript
{
  type: "user.define_outcome",
  description: "Write a competitor-pricing report as report.md",
  rubric: { type: "text", content: "- Every claim cites a source URL" },
}
```